**Confrontation and collaboration compared: the Tahoe Lead Removal Project**

Lead telecommunications cables were laid in Lake Tahoe in 1955 and had gone unused since the 1980s. A lawsuit filed in 2021 added to the environmental and regulatory complexity. The Tahoe Lead Removal Project, a community group that used Claude for its research, chose collaboration with AT&T over confrontation. Anthropic's case study of the group draws the contrasts below.

| Question | Confrontational path | The project's path |
|---|---|---|
| How are past decisions treated? | They are attacked | Removal is presented as completing a technological transition that began decades ago |
| What role does the community take? | Adversaries making demands | Informed stakeholders offering viable solutions |
| What does the case rest on? | Emotional appeals | Data-driven advocacy |

The group's mission statement set out its position directly: "We don't blame AT&T, and they are not a villain in this situation." It went on to say that reviewing the old Bell Labs Technical Journals produced "a deep respect for the incredible technological innovation these cables represented at the time."

Community engagement was part of the same approach. With Claude's help, the group translated complex technical information into accessible materials for the public and for petition drives, and it gathered 832 signatures showing broad support for removal.

Anthropic's case study argues that other communities can replicate the method, which consists of using Claude to synthesize historical documents, regulatory requirements and technical specifications so that a grassroots group can match corporate expertise. Project organizer Evan Dreyer summarized it as "Instead of getting mad, get involved."